# Questions and answers: responsibilities in Enterprise Frontier Safeguards onboarding

These answers are for teams at a platform that onboards its customers to Enterprise Frontier Safeguards (EFS) on Claude Platform.

**What do we need before the first customer?**
There are four items: an organization set up to offer EFS, Anthropic's eligibility list in its newest version, the matching script plus instructions, and a credential for onboarding calls. The script, which matches customers against the list, comes from your Anthropic account team.

**Which credential qualifies?**
It must have the Developer role or higher and belong to the organization that carries your customers' traffic.

**Does the eligibility check reveal our customers to Anthropic?**
No. Matching happens on your systems, and it transmits neither your customer list nor any customer's name.

**Must we run Anthropic's script?**
You can instead apply the rules in the script's instructions with tools of your own.

**Who may see the eligibility list?**
Only people within your organization who need it to check eligibility may see it. The list is confidential under your Agreement with Anthropic, and no use other than checking eligibility is allowed.

**What are we asserting when we mark a customer's user profile as eligible?**
You are telling Anthropic that you established the customer's eligibility as the EFS terms require and that the required records are in your possession. Those records might be audited by Anthropic.

**Anthropic told us that our customers apply directly. Does the list still matter?**
In that case you need neither the list nor the script. The flow for customers who apply to Anthropic replaces steps 1–3 of standard onboarding, which are the eligibility check, creating and marking the user profile, and waiting for approval.